**Self-test: true or false for `limited` sandboxes**

Each statement concerns Claude API calls made from a `limited` cloud sandbox in Claude Managed Agents (beta, header `managed-agents-2026-04-01`). Decide before reading the answer.

**1. The error depends only on which endpoint is called.**
False. Restricted calls return 400, 403 or 404 according to both the call and the key's owner, which is either the session's organization or another organization.

**2. Any call that isn't named as restricted will succeed.**
False. The named calls aren't a complete list of what the API rejects.

**3. Renaming a vault credential is too small a change to be restricted.**
False. An update to only `display_name` or `metadata` fails with 403, as does creating or updating a vault, or creating a `static_bearer` or `environment_variable` credential. For another organization's key this arrives in stages from December 14, 2026. For the session's organization's key it starts at a later date.

**4. The agent can still write files under `/mnt/memory/`.**
True, as far as each mounted memory store's access mode allows. The memory store restrictions cover Claude API calls only.

**5. Trusting another organization lets the sandbox trigger its Claude Code routine.**
False. The routine's token counts as the key, and when another organization owns it the request returns 403 regardless of trust. This error rolls out in stages from December 14, 2026.

**6. A self-hosted worker inside the sandbox is subject to the session event restriction.**
True. Its tool results travel as session events, which fail with 400 for a credential from the session's organization and 400 or 403 for one from another organization, in stages from December 14, 2026.